**We put Azure API Management in front of Microsoft Foundry. Can the Claude add-ins for Excel, Word, PowerPoint and Outlook go through it?**

Yes. Keep the add-in on the Foundry direct connection and add the manifest parameter `azure_base_url`, set to the base URL of the gateway or proxy your organization operates. Azure API Management is one example of such a gateway. The URL has to use HTTPS and must include the path, like this:

`https://ai-gateway.example.com/foundry/anthropic`

If your team already routes Claude Code to Foundry through the same gateway, you don't need to work out a new value. The Claude Office add-in's `azure_base_url` takes exactly what you would put in Claude Code's `ANTHROPIC_FOUNDRY_BASE_URL`.